A bakery wholesaler once tried an AI tool for cold emails, hated the first draft, and went back to typing every message herself. She wants to know whether anyone has thought about the mistakes that drive owners away like that.

Anthropic's Small Business plugin, kept in the GitHub repository anthropics/knowledge-work-plugins, includes a skill called outreach-composer that drafts prospecting email. Its reference file at `small-business/skills/outreach-composer/reference/gotchas.md` lists "The failure modes that get an owner to stop using this skill after one bad draft." Every entry has the same shape: a "Why it matters" explanation, a Bad approach and a Good one. Among the failures covered are writing before learning the owner's voice, compliment openers, empty follow-ups, merge-field templates, sending without approval, mailing guessed addresses at volume, and follow-ups that arrive after a reply.